**Claude Motion: tools for further editing**

Claude Motion, the beta feature in which Claude builds an animation from a prompt, lets users take an animation further in other products. It can be opened in Adobe, Descript, HeyGen, Higgsfield, invideo, Luma AI, or Runway. When Anthropic announced the feature on October 8, 2026, it listed Canva and Captions as coming soon.